Marguerite interviewed two capable people for her florist shop and simply felt one would handle wedding clients better. Now she wonders how much of that impression to put in her note to the other.

The hiring-screener skill in Anthropic's Small Business plugin separates facts from judgment calls. When the reason for declining a candidate is a judgment call, the message should stay general, because in the skill's words "Kind and vague beats specific and arguable." Marguerite's sense of who suits her clients is an opinion the applicant could dispute, so the note should say she is moving forward with another candidate and leave the impression out.

One further limit applies to any reason. The skill keeps an off-limits list, and it tells Claude never to write a reason that touches anything on that list, even when phrased as a compliment.